**Q: One of our marks has a §8 coming up, but nobody is sure we still sell anything under it. I assumed we just file on time and we're fine?**

Timing alone isn't enough, according to the portfolio skill in the ip-legal plugin of Anthropic's claude-for-legal repository. The skill states that a §8 trademark declaration requires use in commerce. For that reason, `/ip-legal:portfolio --audit` flags any mark approaching its §8 that is recorded as `use_in_commerce: false` or whose use is uncertain. Such a mark needs either a use audit before filing or an excusable nonuse declaration. The check applies to trademarks only, and the audit lists affected marks on the line "§8 approaching on uncertain-use marks" for attorney review.